A sports analytics dashboard asks Claude for a long season analysis. The response pauses partway, and besides the usual fields it returns a `container`. The developer's continuation code copies over only the finished blocks and the token.

The dashboard is using Resumable Messages, the Claude API beta (header `resumption-2026-10-08`) in which a paused turn returns a resumption token and finishes in a later request. One more value is required here. If a response in the turn returned a `container`, the resuming request must send the container ID along with the token in `resumption.token`.

To resume later, the dashboard should therefore keep four things: the request, the complete blocks from `content`, the latest `container` ID if there is one, and the last token. The token expires after 24 hours.